**PUT or PATCH semantics? Trying to work out what `POST /v1/agents/{id}` in Claude Managed Agents does to each field.**

It is partial at the top level and replacing within each field you send. Any field omitted from the request is preserved. The scalar fields (`model`, `system`, `name`, `description`) are replaced when supplied. The array fields (`tools`, `mcp_servers`, `skills`) are replaced wholesale when supplied, with no merging of items.

```json
{"name": "Research assistant"}
```

That body renames the agent and leaves its model, system prompt, tools, MCP servers and skills as they were. A supplied `model` object is replaced too, with one exception: when the model `id` is unchanged, an omitted `effort` keeps its stored level.